**Is self-hosting Claude Managed Agents purely a trade-down in features, or do we gain anything that the hosted service lacks?**

You gain four optional features that exist only on a self-hosted server:

- **Choice of inference provider:** model calls can go to the Claude API, a cloud provider, or your own model gateway.
- **Single sign-on:** the server accepts tokens from your OpenID Connect identity provider and assigns roles by group. The server API key keeps working.
- **Secret manager:** the secrets of new vault credentials go to your own secret manager instead of the database.
- **Agent tokens:** a short-lived, signed token travels with an agent's MCP calls, so the receiver can verify which agent is calling.

The hosted service has none of the four, and you can adopt only the ones you need.